`roles/claude.admin` identifies who acts as Organization Admin on Claude Models on Google Cloud (Anthropic managed) when connecting a Google Cloud Storage bucket for Enterprise Frontier Safeguards (EFS, in beta). The person must hold it on the Google Cloud project whose organization will use the bucket. The Organization Admin gets the setup file and connects the bucket. Your organization also needs access to EFS; on Claude Platform, the Programs page of the Claude Console shows it with a **Configure** button if you have it.